# Design note: what changed for Claude Code hooks in January 2026

Hooks let Claude Code run an action when an event occurs, such as PreToolUse (before a tool runs), PostToolUse (after it runs), Stop or SessionStart. Three releases within three days changed where hooks could be declared, what they received and how long they could run.

**Placement.** Version 2.1.0 (January 7, 2026) let agents define hooks in their frontmatter, the configuration fields at the top of an agent definition. The supported events were PreToolUse, PostToolUse and Stop, and those hooks were scoped to the agent's lifecycle. Skills and slash commands gained frontmatter hooks in the same version. A check that matters to only one agent or skill can therefore live beside it.

**Types and options.** Before 2.1.0, plugins could supply only command hooks. That release added prompt and agent hook types for plugins, and it introduced this hook config:

```yaml
once: true
```

**Input.** Version 2.1.2 (January 9, 2026) added `agent_type` to the SessionStart hook input. The field was populated if `--agent` was specified. A SessionStart hook that branches on `agent_type` should also handle sessions started without that flag.

**Time limit.** Version 2.1.3 (January 9, 2026) raised the tool hook execution timeout from 60 seconds to 10 minutes. A PostToolUse hook that needs three minutes to run a test suite would have exceeded the old limit and fits within the newer one.